A debugging checklist for one framework, a template for one type of documentation, an organization's brand guidelines, a preferred commit message format and a team's code review standards all have something in common. Each is specialized knowledge that matters for a specific task. In Claude Code, the customization tool best suited to material like this is a skill, which loads on demand.